Someone who keeps data in Metabase and wants to search its tables and metrics, look through field values, or construct and run queries from Claude can find a listing for that purpose in the Claude Marketplace. The listing is called Metabase, it carries the description "Query and explore your Metabase data", and its address is claude.com/marketplace/plugins/metabase.